An admin may permit a model for Claude Code and then not find it in Slack. That can happen on either plan, because Claude Tag offers only models that it supports. The admin also shouldn't assume the Claude Code model restriction carries over: Team plan organizations don't have it applied in Claude Tag, and among Enterprise plan organizations only some do. The restriction in question is the `availableModels` allowlist in Claude Code server-managed settings.